**My coworker and I both use Claude Code in VS Code, but her chat panel looks different from mine. She installed it last week and I've had it for ages. What's going on?**

The likely cause is the **New Look** setting (`claudeCode.newLook`) in the Claude Code VS Code extension. It changes the design of two areas: the chat panel, where you talk to Claude, and the sessions list.

Its default depends on how the extension was first installed. New Look is on by default when the first install was version 2.1.339 or later, in an up-to-date VS Code desktop app. A recent installer like your coworker may meet that condition, while your first install may predate 2.1.339. With extension version 2.1.333 or later, either of you can switch the setting on or off yourself in VS Code's settings.